**My stop request for a self-hosted work item on the Claude API came back with a 400. I figured that always means malformed JSON, but my body is just `{}`. What else could it be?**

Look at `error.details.error_code` in the response body. The beta Stop Work endpoint, `POST /v1/environments/{environment_id}/work/{work_id}/stop`, has two specific error codes, and both arrive with HTTP status 400:

- `claude_code_key_creator_not_member`
- `organization_on_hold`

Since they share a status, the status alone can't tell them apart; your error handling has to read the code from `error.details.error_code`. These two come in addition to the general HTTP errors that any Claude API method can return, so keep a fallback branch for failures that match neither code.